# Questions and Answers on Component Styling in the build-dashboard Skill

These answers describe the CSS of the build-dashboard skill (`/build-dashboard`), found in the Data Analyst plugin of Anthropic's GitHub repository anthropics/knowledge-work-plugins.

**Which text on a KPI card is largest?**
The headline number, `.kpi-value`, at 28px and font-weight 700. The `.kpi-label` and the `.kpi-change` figure are both 13px. The label is uppercase, colored with `--text-secondary` and spaced at 0.5px, while the change figure has font-weight 500.

**What background are the filter controls designed for?**
A dark one. Labels use `rgba(255, 255, 255, 0.7)`. Selects and date inputs have `--text-on-dark` text over a `rgba(255, 255, 255, 0.1)` background, inside a `rgba(255, 255, 255, 0.2)` border. The `select option` elements take the `--bg-header` background.

**What happens when the table is too wide?**
Its wrapper, `.table-section`, has `overflow-x: auto` and scrolls horizontally. The `.data-table` itself is set to `width: 100%` with `border-collapse: collapse`.

**How do table headers and rows behave?**
Header text is uppercase, stays on one line through `white-space: nowrap`, and cannot be selected because of `user-select: none`. Header cells and body rows both turn #f8f9fa on hover.

**What changes when the dashboard is printed?**
The body turns white, the container loses its maximum width, and the filters disappear. Charts are kept whole across page breaks, and KPI cards get a thin border in place of a shadow.

```css
@media print {
    body { background: white; }
    .dashboard-container { max-width: none; }
    .filters { display: none; }
    .chart-container { break-inside: avoid; }
    .kpi-card { border: 1px solid #dee2e6; box-shadow: none; }
}
```